**Hi! Since adding reconnect logic, my Java console shows some Claude Managed Agents replies twice, once from the history and once live. How do people usually filter those out?**

Keep a `HashSet<String>` called `seenEventIds`. Fill it from the history, then let `add` act as the filter in the live loop, since it returns false for an id that is already present. With the stream already open (iterating it directly needs Java SDK 3.3.0+):

```java
var seenEventIds = new HashSet<String>();
for (var past : client.beta().sessions().events().list(session.id()).autoPager()) {
    Optional<Map<String, JsonValue>> obj = past._json().orElseThrow().asObject();
    seenEventIds.add(obj.orElseThrow().get("id").asStringOrThrow());
}
for (var event : stream) {
    Optional<Map<String, JsonValue>> obj = event._json().orElseThrow().asObject();
    String id = obj.orElseThrow().get("id").asStringOrThrow();
    if (!seenEventIds.add(id)) continue;
    // handle the new event
}
```

Here `stream` comes from `client.beta().sessions().events().streamStreaming(session.id())`, and `JsonValue` is `com.anthropic.core.JsonValue`.